**The real entry point rule**

The real entry point is the code path through which a production application makes its Claude API calls, and it is what an eval runner has to invoke. The alternative, a call re-implemented inside the eval, measures a setup different from the one that ships. The mismatch is silent: scores still arrive, but they describe the copy written for the eval and not the application.